**Getting an answer after Claude Haiku 5.5 declines**

Claude Haiku 5.5 offers neither server-side fallback nor fallback credit, so with `fallbacks: "default"` a declined request stays declined. An application can still obtain a reply through its own logic: notice the refusal, pass the request to another model, and leave the conversation with that model from then on. After a Claude Haiku 5.5 refusal, the new attempt pays the full price of writing the second model's cache. This three-step approach, which also works for other Claude models, is known on Claude Platform as retrying a refused request on another model.